**The "Chat" and "Cowork" options vanished from my message box. Did something break?**

Nothing broke. When the message box no longer shows the "Chat" and "Cowork" options, you have the new Claude experience, which combines chat and Claude Cowork.

The new experience is available on Pro, Max, and Ultra plans. On Team and Enterprise plans, it's available only where Chat and Cowork unified is turned on.

Some steps can look different once you have it. For example, if you have the new look and don't see Projects in the left navigation panel, open your library and select the "Projects" tab.